FastMCP is a high-level framework for building MCP (Model Context Protocol) servers, and it comes with the official MCP Python SDK. The Python MCP Server Implementation Guide in Anthropic's mcp-builder skill lists three things that it provides. First, it generates a tool's description and inputSchema automatically from function signatures and docstrings. Second, it integrates Pydantic models for input validation. Third, it registers tools through a decorator, `@mcp.tool`.

```python
from mcp.server.fastmcp import FastMCP
```